**Making a Plugin required from the command line**

To make an organization-owned Plugin required for the whole organization or for one RBAC Group, a Claude Enterprise administrator sends a JSON body with `installation_preference` set to `required`. The request also carries a content type, the `anthropic-version` header and an Admin API key scoped `write:plugins` as a bearer token:

```bash
curl https://api.anthropic.com/v1/organizations/plugins/$PLUGIN_ID/installation_settings/$TARGET -H 'Content-Type: application/json' -H 'anthropic-version: 2026-10-21' -H "Authorization: Bearer $ANTHROPIC_API_KEY" -d '{"installation_preference": "required"}'
```

Here `$PLUGIN_ID` begins with `plugin_`, and `$TARGET` is `organization` or an `rbac_group_` ID. The Plugins API endpoint being called is Set Plugin Installation Setting.